A product manager asks how much the migration of a Claude-powered game-dialogue generator saved. The developer has a best score from choosing the model, another from prompt tuning and a third from lowering effort, and considers combining them into one slide.

Those selection scores overstate the combined win, since each choice was made on the data that picked it. Step 5 of an eval-driven cost-reduction search supplies the right figure. After the prompt climb, and after the one-cell re-probe if it promoted a cheaper setting, the developer re-samples effort around the chosen point at n>=3, meaning at least three runs.

That run is the pre-registered joint confirm of the full (model, prompt, effort) configuration: its pass criteria are written down before it fires, and it uses held-out cases if any exist. Its result is the number to report, and the per-round scores stay off the headline.